**What columns go in the causes table?** *I traced our invalidated thinking on Claude Sonnet 5.5 to a re-rendered system prompt and to trimmed tool results. Now I'm staring at an empty spreadsheet.*

Both edits change content already sent to the Claude API, which breaks preserved thinking: the `thinking` blocks after the edit no longer match their conversation. In a preserved-thinking migration report, each cause gets a row under seven required columns:

```
Pattern | Site (file:line) | Traffic class | Deliberate? | Conversations affected | First-break turn | Reasoning lost (turns)
```

Sort on the last column and caption the table "ranked by reasoning lost". If the system prompt re-render costs more turns of reasoning than the trimming, it goes first. The Site column points to the file and line where the edit happens.